**There's a note at the top of the consent that the corporate-legal `/written-consent` skill drafted for me. I'm guessing it comes off before the directors sign?**

Correct. The `/written-consent` skill in Anthropic's claude-for-legal repository prepends it as a separate pre-execution note, to be stripped before the consent is signed. The note states that the document is "a draft for attorney review, not an executed consent," and that executing it binds the entity and becomes a corporate record. It adds that a licensed attorney reviews, edits as needed and takes professional responsibility before the consent goes out, and it ends with the instruction "Do not circulate for signature unreviewed."